Customers chatting with the example Claude support bot see neither the setup exchange at the start of the conversation nor the tool use traffic in the middle. In this Python app, tool use and tool result messages are stored with non-string content, so checking `isinstance(message["content"], str)` hides them. The two seeded setup messages are skipped by iterating over `st.session_state.messages[2:]`. Streamlit's `st.chat_message` and `st.markdown` render what is left:

```python
# Display user and assistant messages skipping the first two
for message in st.session_state.messages[2:]:
    # ignore tool use blocks
    if isinstance(message["content"], str):
        with st.chat_message(message["role"]):
            st.markdown(message["content"])
```